**Only big changes like swapping the endpoint URL cancel Inference hooks auto-recovery, correct? I just made a small settings tweak after the trip.**

Size doesn't matter here. In Claude Enterprise Inference hooks, the circuit breaker stops enforcement after sustained failures of your AI security server, and Anthropic's background recovery checks run only while the settings remain exactly as they were at the trip. Changing any Inference hooks setting stops them, and rotating the signing secret counts as a change.

Your tweak therefore ended the checks, and the breaker will no longer reset on its own. Finish fixing the server, then turn **Enforce verdicts** back on from the Inference hooks settings page. That step needs the `organization:manage` permission, held only by the Owner and Primary owner roles.